For reviewing Jupyter notebooks and Python scripts, the Claude Cookbooks repository (anthropics/claude-cookbooks on GitHub) has a dedicated command. The central instruction given to Claude reads: "Review the specified Jupyter notebooks and Python scripts using the Notebook review skill." This command, described as a "Comprehensive review of Jupyter notebooks and Python scripts", is defined in the file `notebook-review.md` inside the repository's `.claude/commands/` directory.